The file on the shared drive is named with revision D, but a purchasing agent about to ask three machine shops for prices notices that the company's item record says something else. He wants to know whether the request can go ahead with a note attached.

Under the `supplier-quote-request` skill in Anthropic's Claude for Manufacturing plugin, it cannot. In Step 2, Claude pulls the drawing and specification and verifies the revision against the item master in the plant's ERP system. The skill states: "A revision mismatch is a hard stop, not a warning." Claude reads the revision from the drawing's title block rather than the filename. It then reports both revisions, each with its source, and does not pick one. Which revision is correct is a controlled-document question with an owner, so the skill leaves the resolution to that person.